To turn records in a data platform or a connected app such as Salesforce into a dashboard, you can let Claude write the queries. Every chart displays the query behind it and when it was last refreshed. The same source data can also become a data story, a narrated short video, or a letter. This is the Data artifact template in Claude, offered on Pro, Max, Ultra, Team, and Enterprise plans. For Enterprise organizations the default switches to on as of November 20, 2026, except where an owner has saved a setting already.